An IP specialist who joined a software company last month has drafted her first request to remove copied documentation from another site. She isn't sure whose sign-off the company requires or whether this matter must go higher.

The takedown skill in the ip-legal plugin of `anthropics/claude-for-legal` shows the answer inside its loud gate, the warning displayed before a DMCA takedown notice is finalized. The gate names the approver, taken from the practice profile's Enforcement posture → Approval matrix → "DMCA takedown (ordinary)" row. It also lists any automatic escalations from the practice profile that this matter triggers.

The practice profile is the file `~/.claude/plugins/config/claude-for-legal/ip-legal/CLAUDE.md`, written by `/ip-legal:cold-start-interview`. If it is missing or still contains `[PLACEHOLDER]` markers, the skill stops and asks for setup, because it depends on the approval matrix.